Holding every encryption key IAM action on Claude Platform on AWS still does not let a principal connect a registered customer-managed encryption key (CMEK) to a workspace. Two other things are required. On the AWS KMS side, the principal must have `kms:DescribeKey`, `kms:Encrypt`, and `kms:Decrypt` for that key. On the platform side, it needs a workspace action: `CreateWorkspace` for `POST /v1/organizations/workspaces`, or `UpdateWorkspace` for `POST /v1/organizations/workspaces/{id}`.